Three questions tell an operator whether a Kubernetes cluster can run self-hosted Claude Managed Agents sandboxes as ordinary containers. Is the cluster somewhere other than Google Kubernetes Engine (GKE), and does it satisfy the requirements for other clusters, leaving aside the sandboxed runtime? Are there nodes that can be given over to sandboxes, with no other workloads on them? Does the sandbox values file set `platform` to `generic`, `aks`, or `eks`? Every answer has to be yes before sandboxes can run under `runc`, the standard container runtime.